**Q: Could a workload impersonate a different service account by editing `service_account_id` in its Claude API token exchange?**

No. In Workload Identity Federation (WIF), where an identity provider's JWT is exchanged at `POST /v1/oauth/token` for a short-lived Anthropic token, the acting identity comes from the federation rule. The request names that rule in `federation_rule_id` (an `fdrl_...` ID), and the rule's target service account is the one the token acts as.

The `service_account_id` field selects nothing. It is optional, so a valid request can leave it out altogether. A caller that does include it must send the `svac_...` ID of the rule's own target account. The same holds for `ANTHROPIC_SERVICE_ACCOUNT_ID`, the environment variable that the Anthropic SDK reads.